**Assembling `content` from a stream that pauses**

When a streamed Claude API turn pauses partway through a block, that block doesn't belong in the response's `content`. Code that builds responses from raw stream events spots such a block by how it closes, with `incomplete: true`, and omits it. Code that uses an SDK takes another route and reads the final message, which has the same fields as a non-streaming response. Both routes start from streaming, the recommended handling for Resumable Messages (beta) requests as for other long requests.